**Sharing one monthly limit across a group on a Claude apps gateway**

A team can draw on a single monthly sum, for example $5,000, while every member keeps an individual cap. On a Claude apps gateway both figures go in the same request, the one that sets the group's monthly cap with its `scope` and `"period": "monthly"`. The request's own `amount` is the per-member cap. The shared limit, called a pooled budget, is an added field named `pooled_budget`, where `"500000"` stands for $5,000.

```json
"period": "monthly",
"pooled_budget": {"amount": "500000"}
```